Maren inherited a large web application from a colleague who left the team. She works with Claude Code in the terminal, and she wants a way to jump from a function call to the place where the function is written, see everywhere a helper is used before she renames it, and catch mistakes in the code.

The typescript-lsp plugin addresses these needs. It is a TypeScript/JavaScript language server plugin for Claude Code, and it provides code intelligence features such as go-to-definition, find references, and error checking. Those three features line up with Maren's three wishes: locating a definition, listing usages, and spotting errors.

She can find it in the `plugins` folder of Anthropic's `claude-plugins-official` GitHub repository, at `plugins/typescript-lsp`. That folder holds the internal plugins that Anthropic develops and maintains.